Claude Tag, Anthropic's product for adding Claude to Slack channels, relied on a lightweight classifier before its August 13, 2026 update. The classifier decided when Claude should act by looking at each new message on its own and making one yes-or-no call. It did not take in the wider context of the channel around that message. The update removed the classifier.